A contracts administrator in Manchester is asked whether a lawyer has reviewed the ending of a dispute. Her answer is no, and she does not know whom to ask.

For a non-lawyer in that position, the matter-close skill in the litigation-legal plugin of Anthropic's claude-for-legal repository tells Claude to generate a one-page brief to bring to an attorney. It covers the matter, the resolution type and terms, final exposure against initial exposure, reserve accuracy, related matters or appeals still live, what could go wrong with premature closure, and what to ask the attorney.

To find a licensed professional, the skill points to the professional regulator's referral service as the fastest start: the state bar in the US, the SRA/Bar Standards Board in England & Wales, the Law Society in Scotland/NI/Ireland/Canada/Australia, or the local equivalent.